A chat-ops bot at a smart-thermostat maker posts new Claude organization events, but it finds them by downloading the whole day again and comparing lists. A cursor-driven incremental read of the Compliance API Activity Feed asks only for what is newer than a saved position. The key needs the `read:compliance_activities` scope.

```bash
curl --fail-with-body -sS -G \
  "https://api.anthropic.com/v1/compliance/activities" \
  -H "x-api-key: $ANTHROPIC_COMPLIANCE_ACCESS_KEY" \
  -H "anthropic-version: 2026-10-21" \
  --data-urlencode "limit=5000" \
  --data-urlencode "before_id=activity_01DeFgHjKmNpQrStUvWxYzAb"
```

The `before_id` value is a cursor: the `first_id` from the final response of the previous run, the one where `has_more` was `false`. It is an opaque string, to be stored and sent back unchanged. A `limit` of 5,000 is the page maximum. When the company rotates its keys, the saved cursor stays valid, so the bot continues from the same position.